**A denied address that keeps working in cloud sessions**

Hannah administers developer tooling for her company. She put the address of a project-management integration on the MCP denylist, yet Claude can still call its tools in Claude Code cloud sessions.

The integration is a claude.ai connector, an MCP server connected through claude.ai. In cloud sessions the cloud host passes connectors in, and it can do so under a different URL. An allowlist or denylist entry written for the connector's own URL may therefore match nothing.

To block connectors in cloud sessions, Hannah should name what is permitted instead of what is denied. She sets an allowlist limited to managed settings and lists only her company's own servers in it, identifying each one by `serverUrl` or `serverCommand`. Server-managed settings are one place to put that allowlist.